**Q: I've heard Claude is already pretty hard to push off course. So can I skip guardrails on our public customer service bot?**

Claude does have inherent resilience to misuse, out-of-scope queries, and inappropriate responses, so what you heard is accurate. Preventing those risks still matters when you deploy a chatbot, especially in customer service, and you can strengthen it with added guardrails on both inputs and outputs.

The extra steps include reducing hallucination with fact-checking and citations, cross-checking answers against company policy, avoiding unauthorized commitments, mitigating jailbreaks, filtering competitor mentions, increasing output consistency, and removing personally identifiable information from responses unless it is explicitly required and authorized.